At a landscaping company, open-source Keycloak guards two MCP servers, one for crew schedules and one for customer tickets. The operator wants agents on self-hosted Claude Managed Agents to get their own tokens from it, and drafts a single settings entry listing both tool URLs.

Keycloak can act as the authorization server for workload authorization grants (WAG, in beta), in which the server signs a short-lived token for an agent and trades it for an OAuth access token. It needs extra setup, and the draft must be trimmed: with Keycloak, the `urls` list of the entry holds only one MCP server's full URL.

```yaml
agent_identity:
  wag:
    authorization_servers:
      - issuer: https://login.example.com
        urls:
          - https://mcp.example.com/tickets
```

When a developer later adds the `wag` credential to a vault, the credential's scope must always be set with Keycloak.